Ex Parte is a plugin listed in the Claude marketplace, and it is intended for Ex Parte Enterprise users. According to its listing, the plugin lets those users do three kinds of work inside Claude: research U.S. patent litigation, explore legal profiles, and read existing reports together with the source documents that are available. The marketplace page is at claude.com/marketplace/plugins/ex-parte.